A platform engineer reading an agent transcript finds his server's directory layout in it. A download had failed, and his driver passed the raw exception message along.

The browser toolset (`browser_toolset_20260801`), a beta helper in the Anthropic TypeScript SDK, hands error text to the model unredacted. That holds whether a member throws `ToolError` or any other exception, and in both cases the run continues. He rewrites his errors as fixed phrases, such as "The page did not load", with no paths or URLs in them, and he never uses `String(err)`. The same rule covers the `error` field of a `download_failed` state change, which is where his leak happened.

One exception type behaves differently. A `ToolsetUsageError` signals a mistake in his own code or options. It propagates and stops the run.